A legal operations manager has a folder of deal papers: a term sheet, a few to-do lists and the signed agreement. She asks which document matters most for setting up post-closing tracking.

For the integration-management skill in Anthropic's claude-for-legal corporate-legal plugin, the answer is the full purchase agreement (PA), which produces the most complete tracker. The skill treats two parts of it as the authoritative source for hard deadlines and legal obligations: the Required Consents schedule, which names the counterparties whose consent the agreement requires, and the post-closing covenants section.

She can upload the agreement or give a connected document path when running `--init`. The skill has Claude read five things from it: the post-closing covenants, the Required Consents schedule, the survival periods, the escrow terms and the earn-out provisions.